**Designing questions so grading can be automated**

An evaluation of Claude that seems to demand manual scoring can often be automated by changing how its questions are posed. The aim is a structure that allows automatic grading without drifting away from the task being measured. "Building evals", a Claude Cookbook recipe published March 3, 2024, recommends this kind of design and points to one frequently used technique for it: rewriting questions as multiple choice.